**External Storage still attached after archiving a Workspace (Claude API)**

A Workspace can end up archived while still holding External Storage, if that storage was attached while the archive was taking place. The remedy is a second archive of the same Workspace, made by a caller holding the `data-controls:external-storage:attach` permission, which detaches the storage. The Claude API's Archive Workspace endpoint signals this situation with HTTP status 409 and the code `storage_attached_during_archive` in `error.details.error_code`.